Which sentences in a Slack channel's Claude Tag instructions were written on the channel, and which were inherited? A read of the channel's stored values (`include_inherited` left at `false`) returns only its own text, and the same kind of read on the workspace returns the workspace's. For the Slack defaults, check claude.ai. The instruction source list in the beta Claude Tag API, available just to Claude Enterprise organizations, can't answer this, because it shows whose text comes first and not where any level's text stops.